# Design note: a per-project access table for Claude Design, built from the Compliance API feed

**Goal.** Keep a table of who can reach each Claude Design project, using activities from `GET /v1/compliance/activities`.

**Key member rows by type as well as ID.** A project member is not necessarily a person. In `design_project_member_added`, `design_project_member_removed`, and `design_project_member_role_updated`, the `principal_type` field distinguishes a user ("account"), a named access group ("compartment"), and an authorized agent ("trusted_service"). When a member is added, `principal_id` is a tagged user ID like "user_01HX..." only for "account"; for the other two it is the group's or the service's identifier. Each row therefore uses the key (`design_project_id`, `principal_type`, `principal_id`), and only "account" rows are matched against user records.

**Drop rows on revocation.** A `design_project_member_removed` activity means that a member's access was revoked. It supplies `design_project_id`, `principal_id`, and `principal_type`, which are the three parts of the key.

**Store the link's audience separately.** `design_project_sharing_updated` reports changes to the project's link, and its `new_scope` says who the link is set to work for:

- "invited": the owner and individually invited members only.
- "org": anyone in the project's organization, provided the organization's own sharing settings permit org-wide visibility.
- "public": a legacy value that projects created before link sharing was restricted may report.

The column accepts all three values so that older projects load correctly.

**Known limit.** The column is labeled "stored scope" and not "effective audience". `new_scope` captures the project's setting as the actor changed it. Settings at the organization level can restrict the link further, and since changes to them are not project events, a table built from project activities does not reflect them.